`block.type` is the value to branch on when reading an adaptive thinking response from the Claude API in the Anthropic Python SDK. Looping over `response.content`, a block of type `"thinking"` is read through `block.thinking` and a block of type `"text"` through `block.text`. The request includes `"display": "summarized"` because thinking text is empty by default on Claude Opus 5.6.

```python
response = client.messages.create(
    model="claude-opus-5-6",
    max_tokens=16000,
    thinking={"type": "adaptive", "display": "summarized"},
    output_config={"effort": "high"},
    messages=[{"role": "user", "content": "What is 27 * 453?"}]
)

for block in response.content:
    if block.type == "thinking":
        print(f"Thinking: {block.thinking}")
    elif block.type == "text":
        print(f"Response: {block.text}")
```